**Reading the workspace ID from a Messages API response in Python**

A workspace is a subdivision of a Claude Platform organization, identified by an ID that starts with `wrkspc_`. To learn which workspace served a Claude API request, read the `anthropic-workspace-id` response header. It arrives next to `request-id` and `anthropic-organization-id`, and it holds the ID of the workspace that the request's API key or access token resolved to. The default workspace is no exception: its own `wrkspc_` ID appears there too.

1. Set `ANTHROPIC_API_KEY` to a key that is scoped to a single workspace. Do not use an Admin API key for this.
2. Call the Messages API through the Python SDK's raw response accessor, `with_raw_response`, which gives access to the headers.
3. Get the header by name.

```python
client = anthropic.Anthropic()

response = client.messages.with_raw_response.create(
    model="claude-opus-5-6",
    max_tokens=1024,
    messages=[{"role": "user", "content": "Hello, Claude"}],
)
workspace_id = response.headers.get("anthropic-workspace-id")
print(f"Workspace ID: {workspace_id}")
```

The output looks like this:

```text
Workspace ID: wrkspc_01JwQvzr7rXLA5AGx3HKfFUJ
```

Two situations leave the header out. One is a credential that resolves to no workspace, as on Admin API requests. The other is a request that fails before authentication finishes, for instance with a 401 error.

The technique is not limited to messages. Other Claude API endpoints expose the header through the same accessors, and that includes the Claude Managed Agents APIs. When you create a Managed Agents session, reading `anthropic-workspace-id` from the creation response tells you which workspace owns the session.